**What do I get back from Get Federation Issuer?**

Before I write parsing code, what kind of thing does the Claude API return when I fetch a federation issuer by ID?

**Answer:** The response is a `BetaFederationIssuer` object. It represents a registered external OIDC identity provider, which is an outside provider that your organization trusts for the RFC 7523 jwt-bearer grant. You receive it from the beta endpoint `GET /v1/organizations/federation_issuers/{federation_issuer_id}`, and its `type` is `"federation_issuer"`. The request needs an OAuth access token with the `org:admin` scope, and Admin API keys are not accepted.